**Q: I'm new to this. After a few resumes, Claude finally came back with `end_turn`. How do I carry on the conversation from there?**

That stop reason closes the turn. With Resumable Messages, the Claude API beta (header `resumption-2026-10-08`) that spreads one assistant turn over several requests, you collect the blocks of every response of the turn in a single `assistant` message. Treat the final response the same way: append its `content` to that existing `assistant` message instead of starting a second one. After that, add your next `user` message and send the request without a resumption token. The token is the value in `resumption.token` that continues a paused turn, and this turn is no longer paused. The rare exception is `schema_enforcement_failed`, where you discard the response.